**Why Excel chats never appear in PowerPoint on a Mac**

Elise, a marketing lead on a MacBook, discussed campaign numbers with Claude in Excel and now looks for that conversation in PowerPoint. Her IT colleague digs through the disk for one shared history file and finds none.

On macOS, Claude for M365 storage is divided by Office app. Every app runs inside its own sandbox container, so Excel, Word, PowerPoint, and Outlook always have separate chat histories. Elise needs to reopen Excel to see the conversation.

For her colleague, the layout goes as follows. Each app's container holds one folder per address, meaning the web address from which the add-in is served. That folder contains a LocalStorage SQLite file for that address and an IndexedDB folder with one SQLite file for each database. Windows differs, since it splits the store by signed-in Office account.